After a Go program has declared an MCP server for a Claude Managed Agents agent, it hands the server's tools to the agent by repeating the server's name in the tool list. The string `"github"` therefore appears twice in the beta `anthropic.BetaAgentNewParams`, once as the declared `Name` and once as the reference to it:

```go
MCPServers: []anthropic.BetaManagedAgentsURLMCPServerParams{{
    Name: "github",
    URL:  "https://api.githubcopilot.com/mcp/",
}},
Tools: []anthropic.BetaAgentNewParamsToolUnion{{
    OfMCPToolset: &anthropic.BetaManagedAgentsMCPToolsetParams{MCPServerName: "github"},
}},
```

The union variant doing this work in the `Tools` slice is `OfMCPToolset`.